A computational chemist is writing a short setup note for his labmates and wants to state exactly which callable functions a new drug-property plugin brings to Claude. For the Inductive Bio plugin in the Claude marketplace, the listing names two tools provided by its MCP server:

```
list_available_models
predict_properties
```

These two names are the complete tool list that the listing shows. His note can also explain what the server gives access to: Inductive Bio's models for the physicochemical properties LogD (lipophilicity) and pKa (acid/base ionization). Labmates who want Inductive Bio's full suite of ADMET (absorption, distribution, metabolism, excretion, and toxicity) models are directed by the listing to reach out to the company at https://www.inductive.bio/book-a-demo.